An operations analyst named Owen has a browser agent filling in an online order form. One text box already holds old content, and he wants it selected in one go; elsewhere he needs to delete a few characters with several presses in a row.

Both cases fit the `key` action of the Claude Messages API browser toolset, input type `BrowserKeyInput`, which presses a key or key chord. Two separators carry different meanings. A "+" joins modifiers to a key so they are pressed together, as in "ctrl+a" or "cmd+shift+p". A space puts presses one after another, as in "Backspace Backspace Delete". Familiar names such as "Return", "Tab", "Escape" and "BackSpace" are supported. Owen's two inputs:

```json
{ "text": "ctrl+a" }
```

```json
{ "text": "Backspace Backspace Delete" }
```